# One Run of `daily-production-report`, in Order

The `daily-production-report` skill in the Claude for Manufacturing plugin (GitHub repository anthropics/claude-plugins-official) lays out this sequence for a plant's morning production report.

1. **Lockout check.** The lines naming machines to lock out lead the reply and the page. They are instructions: Claude is told to write "lock it out", and never "it is locked out" or "keep it locked out" unless a person or a record says so. The lines stay on the page even in that case.
2. **Freshness.** If last night's export did not land, the report says so next.
3. **Output against plan,** by line, cell and product, with variances.
4. **OEE** (overall equipment effectiveness), with availability, performance and quality always separate.
5. **Downtime,** ranked by minutes and also by frequency.
6. **Cost.** Scrap and downtime are priced in dollars with the rate assumption stated.
7. **Week-over-week movers,** after which any breakdown diagnoses are folded in.
8. **Exceptions** needing a decision today. Each significant one gets a single reschedule or changeover move with its consequences traced, drafted and not applied, and never a re-optimised day.
9. **Floor view,** when a floor plan is on file or attached. Each machine's OEE, availability and downtime are drawn on a floor schematic. The layout is set up once from a PDF or image that is read once and never stored, confirmed by a person, and kept under `### Floor layout - <site>` in the plant profile (the plant setup page).
10. **Delivery.** The page goes to `report-output/`, and the reply is a summary of about 150 words naming it. Run alone, the skill never publishes and closes with the placement line "save it over yesterday's".